**What does the number mean in Claude Code's "Couldn't send feedback (server returned 403: Access Forbidden)"?**

It's the response code from the feedback service. The pattern is `(server returned <status>)`, placed straight after `Couldn't send feedback`. When the service also sent a message of its own, Claude Code appends that text after the code. In your example, `403` is the status and `Access Forbidden` is the service's message. If the service sent no message, you see the status alone.

Consider the report not received. If sending continues to fail, file it at github.com/anthropics/claude-code/issues, and omit code, transcripts, and anything else confidential, because issues there are public.